Opening Claude in a phone or iPad browser, or in Claude for Android, won't bring up the redesigned layout. Seeing it takes a recent Chrome, Edge or Firefox, Safari 26 or later on a Mac, Claude for Mac, or version 6.0 or later of Claude for Windows or Claude Desktop for Linux. These are the platform requirements for the new look, which is in beta and gradually reaching Free, Pro, Max and Ultra accounts.